**Q: Reviewing teardown for Zoom screen share capture on Windows. I assume cleanup deletes the renderer along with the delegate and listener?**

Not in the Windows Meeting SDK example from the partner-built Zoom plugin for Claude (anthropics/knowledge-work-plugins). Its `cleanup()` function calls `stopShareCapture()`, which unsubscribes the renderer, and then only sets the share renderer pointer to `nullptr` without deleting it. A comment in the code says the renderer will be destroyed when unsubscribed. The two objects that the example does delete are the renderer delegate, which receives frames, and the share event listener.

```cpp
void cleanup() {
    stopShareCapture();

    if (g_shareRenderer) {
        // Renderer will be destroyed when unsubscribed
        g_shareRenderer = nullptr;
    }

    delete g_shareDelegate;
    g_shareDelegate = nullptr;

    delete g_shareEventListener;
    g_shareEventListener = nullptr;
}
```